**What happens in the browser step of the application**

A developer of a museum audio-guide platform has just opened an application link and happens to be signed in to a hackathon organization left over from last year. She thinks she can click through now and move the connection later. Her company serves Claude to museums through Amazon Bedrock.

The page is the Verification Portal, part of applying to be an Enterprise Frontier Safeguards (EFS) platform. It has three steps:

1. Sign in to the Anthropic organization that will hold the user profiles, which identify each end customer to Anthropic.
2. Link the AWS account and apply to be a platform.
3. Accept the EFS terms for customer use.

She should switch organizations first: after an AWS account is linked to an Anthropic organization there, the applicant can't unlink it on its own.